**Filling a drift table without guessing**

"— pending target from advisor" is what a drift-table cell shows when a target or band is missing, because no cell may be left empty or guessed. Drift and $ Over/Under get calculated only where target and current weight are both known. Sleeves normally come from the IPS (investment policy statement) or model; lacking that structure, eight template classes apply: US Large Cap Equity, US Small/Mid Cap, International Developed, Emerging Markets, Investment Grade Bonds, High Yield / Credit, Alternatives and Cash, each with Target %, Current %, Drift and $ Over/Under. These conventions belong to the portfolio-rebalance-review skill in Claude for Financial Advisors.